# Questions about accepted risks on automatic and information-only controls

The Security posture page in claude.ai refuses some saves to protect a stored comment that the member cannot see. Attestations, the values saved on controls, get different wording and buttons on automatic controls and information-only controls.

**Why does my refusal message mention a "reason"?**
For an accepted risk on either type of control, the refusal messages replace "attestation" with "accepted risk" and "comment" with "reason." Wording and language can vary in claude.ai more generally. Go by meaning and timing: the hidden-comment message follows a click on **Attest**, and the loading message shows where **Attest** cannot be clicked.

**Where is the actions menu on my ended attestation?**
**Clear attestation** usually sits in the actions menu at the end of the attestation's line in the control's details. An ended attestation on an automatic or information-only control has a button with a trash icon there instead.

**What does the clear confirmation normally say?**
It follows the message you got. A comment hidden from your organization goes unmentioned. A loading failure adds "Clearing also deletes any comment that couldn't be loaded.", which says "reason" for an accepted risk on these controls.

**When does the confirmation ignore the message?**
Three conditions must hold. The value is Accepted risk or Failed, the control is automatic, and a note says the attestation is not in effect because the control's check passes. The confirmation then states that any comment saved with the attestation will be deleted and that clearing cannot be undone, using "reason" for an accepted risk. It leaves out the sentence about a comment that could not be loaded.